**Did the deprecation break our tunnel certificate script?**

We've got a job that calls `GET /v1/organizations/tunnels/{tunnel_id}/certificates/{certificate_id}`. I just noticed it's labelled deprecated, and I assumed that means it has stopped answering already. Do I have to rewrite it today?

**Answer:** It hasn't been switched off yet. Existing integrations with the Claude Admin API's Get Tunnel Certificate endpoint continue to work with the `mcp-tunnels-2026-05-19` beta header and the `org:manage_tunnels` scope. That holds only for the migration window, and the endpoint will be removed after it. Plan a move to its replacement, `/v1/tunnels` on the Claude API, which uses the `anthropic-beta: mcp-tunnels-2026-06-22` header and a WIF token with the `workspace:manage_tunnels` scope.